Parsing shorthand is meant to give way to structured audit output in the openshell-policy quickstart from claude-quickstarts. With OpenShell 0.1.2's docker driver, `ocsf_json_enabled` produces nothing on disk, because neither the supervisor nor the workload can create the log file. The condition for switching is that OpenShell either writes the JSON to a location the supervisor can write to or exports it; at that point the quickstart's ARCHITECTURE.md says to prefer the upstream OCSF export.